**Repeated billing and repeated tool runs on a thread retry**

Output gets billed a second time, and tools may execute a second time, when a retry restarts a call from the beginning. On Anthropic TypeScript SDK message threads (beta), a restart is what happens when you try again after an automatic resume has failed or after you left its stream. Part of the call survives: its container stays with the thread, and so do its `system` and `tools` when it was the call that created the thread. You supply the remaining params and options once more.